`cache_read_input_tokens` is one of three `usage` fields that share the input count when a Claude API request uses prompt caching. The other two are `cache_creation_input_tokens` and `input_tokens`. All three count toward the context window, so caching part of a prompt changes where its tokens are reported without making the window any less full.